A federation rule for the Claude API uses `subject_prefix` to match the SPIFFE ID in the `sub` claim of an Idira Secure Workload Access JWT-SVID, a short-lived identity token. Editing `subject_prefix` to fit `sub` is the right repair on one condition: the ID in `sub` belongs to your workload or to the spiffe-helper that writes its token file. This is the fix for a Workload Identity Federation exchange rejected with a `401` `authentication_error` and the reason `match_subject_prefix`.